Promoting only those agents that clear a team's chosen thresholds requires running each newly tagged version against regression eval sets prior to release, which is the work of an agent release CI/CD pipeline. Putting every task through the agent, grading the results and reporting a score is the work of an evaluation harness. The harness can gate releases too, and can score an agent that runs beside the human process without making real decisions, a setup called shadow mode. These are two parts of the production-ready stack in Anthropic's article "Don't let infrastructure slow down your agent build."